`issuer_id`, `target` and `workspace_id` are the fields through which `okta-pipeline`, Anthropic's example federation rule for Okta, points at other resources. They name the registered issuer, the service account that matching tokens map to, and a workspace. The rule, used in Claude API Workload Identity Federation, also sets an OAuth scope of `workspace:developer` and a token lifetime of 600 seconds.

```json
{
  "name": "okta-pipeline",
  "issuer_id": "fdis_...",
  "match": {
    "subject_prefix": "0oa1b2c3d4e5f6g7h8i9",
    "audience": "https://api.anthropic.com"
  },
  "target": { "type": "service_account", "service_account_id": "svac_..." },
  "workspace_id": "wrkspc_...",
  "oauth_scope": "workspace:developer",
  "token_lifetime_seconds": 600
}
```